A credential that a person added to a Claude Tag Bundle in claude.ai can still be updated or deleted by code. Read-only credentials are the exception. Because of this reach, keep the set of people who hold a key with write access small: in the Claude Tag API, a beta for Claude Enterprise organizations only, that is any key carrying the `write:claude_tag` scope.